**A PHP colleague writes `toolChoice`, my C# code has `ToolChoice`, and the Python sample says `tool_choice`. Are these three separate features?**

They are one Claude API parameter spelled three ways. Python uses `tool_choice`. The Java and PHP SDKs use `toolChoice`, with a lowercase first letter, while the C# and Go SDKs use `ToolChoice`, capitalized.

Under any spelling, this is the setting that forces tool use: type `tool` makes Claude call a tool that you name, and type `any` makes Claude call a tool that it picks. Forcing works on models that accept it, such as Claude Opus 5, and returns an error with manual extended thinking. Claude Fable 5.2 and 5.1, Mythos 5.2 and 5.1, Opus 5.6 and 5.5, and Sonnet 5.6 and 5.5 reject both types with a 400 error.